Only two advisor models were valid for an executor running `claude-fable-5-2` or `claude-mythos-5-2` as of November 9, 2026, and they were those same two models, Claude Fable 5.2 and Claude Mythos 5.2. Every other choice produced a 400 error, so choosing Claude Fable 5.1 as the advisor for a Claude Fable 5.2 executor failed. Developers migrating from Claude Fable 5.1 met this breaking change in their use of the advisor tool.